A proxy or gateway named in `ANTHROPIC_BASE_URL` receives up to three ID headers on each model call from a self-hosted Claude Managed Agents server that uses the Claude API as its inference provider (the service answering model calls). They can't be turned off by any setting, and servers on other providers never send them. The values are server-generated IDs. The session that the call serves is in `anthropic-managed-agents-session-id`, that session's agent is in `anthropic-managed-agents-agent-id`, and its environment is in `anthropic-managed-agents-environment-id`.